# Q&A: The Zoom Chatbot API reference in the Zoom plugin for Claude

**I found a file called chatbot.md inside the Zoom plugin. What is it, and what is the plugin for?**

The Zoom plugin is a partner-built Claude plugin in Anthropic's knowledge-work-plugins GitHub repository. Its purpose is planning, building and debugging Zoom integrations. The file you found belongs to the plugin's rest-api skill, at `partner-built/zoom-plugin/skills/rest-api/references/chatbot.md`. It describes itself as the "Authoritative endpoint inventory for Chatbot," meaning that it lists the operations of the Zoom Chatbot API with their HTTP methods, paths, summaries and operation IDs. The file says that it mirrors the official Zoom API Hub OpenAPI document for the Chatbot product area.

**Base URL for Zoom chatbot calls? And where's the spec?**

According to the Zoom plugin's rest-api reference, the Zoom Chatbot API uses the base URL `https://api.zoom.us/v2`. The canonical OpenAPI JSON, the machine-readable description of the endpoints, is at https://developers.zoom.us/api-hub/chatbot/methods/endpoints.json. Endpoint paths in the inventory are written relative to the base URL, so the path `/im/chat/messages` corresponds to this full address:

```
https://api.zoom.us/v2/im/chat/messages
```

For authentication details, chatbot.md points to a sibling file, `authentication.md`, in the same references folder.

**I'm new to Zoom development and assumed the Chatbot API would have dozens of endpoints spread over many categories. Is that right?**

No, the inventory in the Zoom plugin's chatbot.md is small. It counts 4 endpoint operations, 3 path templates and 1 tag. A tag is the label under which operations are grouped, and the only one here is "Chatbot Messages." The four operations send a chatbot message, edit one, delete one, and handle link unfurls. There are fewer path templates than operations because editing and deleting use one path with different HTTP methods. The three templates are these:

```
/im/chat/messages
/im/chat/messages/{message_id}
/im/chat/users/{userId}/unfurls/{triggerId}
```

**Just confirming before I wire this up: to have my Zoom bot post a message, I POST to /im/chat/messages, yes?**

Yes. The Zoom plugin's Chatbot API reference lists that operation with the summary "Send Chatbot messages" and the operation ID `sendChatbot`. An operation ID is the name that identifies one operation in the OpenAPI document. The method and path are:

```
POST /im/chat/messages
```

The path has no placeholders to fill in, unlike the edit and delete path, which includes `{message_id}`. It sits under the base URL `https://api.zoom.us/v2`. Before implementing the call, look up its exact scopes on the Zoom API Hub operation page, as the reference advises.

**My Zoom chatbot sent something with a typo in it, oops. I figured fixing a message and removing it would be two totally different URLs. Are they?**

They are not. In the Zoom Chatbot API, as inventoried by the Zoom plugin, both operations share the path template `/im/chat/messages/{message_id}`, and the HTTP method decides what happens:

```
PUT    /im/chat/messages/{message_id}
DELETE /im/chat/messages/{message_id}
```

`PUT` edits an existing chatbot message and has the operation ID `editChatbotMessage`. `DELETE` removes a chatbot message and has the operation ID `deleteAChatbotMessage`. To correct the typo, use the `PUT` form with the message's ID in place of `{message_id}`. To remove the message, use the `DELETE` form with that same ID.

**Which Zoom Chatbot API endpoint covers link unfurls, and what goes in its path?**

The Zoom plugin's chatbot.md lists one operation with the summary "Link Unfurls." It uses the `POST` method and has the operation ID `unfurlingLink`:

```
POST /im/chat/users/{userId}/unfurls/{triggerId}
```

Two placeholders appear in the path, `{userId}` and `{triggerId}`, which makes it the only one of the four Chatbot operations with two path parameters. It is also the only one whose path begins with `/im/chat/users` instead of `/im/chat/messages`. The operation is still grouped under the "Chatbot Messages" tag along with send, edit and delete.

**I've worked with Zoom OAuth before. My understanding is that I shouldn't assume one scope covers the whole Chatbot API and should verify each call separately. Correct?**

That matches the guidance in the Zoom plugin's Chatbot API reference. Scopes are the named permissions that an API call requires, and the reference notes that scope names "are defined per operation and frequently use granular scope names." It tells developers to check the Zoom API Hub operation page for the exact scopes before implementation. The endpoint table in chatbot.md shows only method, endpoint, summary and operation ID, with no scope column. An app that calls both `sendChatbot` and `editChatbotMessage` should therefore have each operation's page checked.

**The Zoom plugin's rest-api skill has an examples folder. Can I just copy endpoint paths out of there and skip the reference file?**

The reference advises against treating the examples that way. The Zoom plugin's chatbot.md says that the rest-api skill's `examples/` folder, which it links as `../examples/`, is "for orchestration patterns, not as the canonical source of path names." For endpoint discovery and inventory, use chatbot.md itself. Its endpoint methods and paths are generated from the `paths` object of the official Zoom API Hub, so an entry such as `POST /im/chat/messages` comes from Zoom's own OpenAPI document. Read the examples for orchestration patterns, and take path names from the reference file.